Two colleagues at a small agency run the same recent Claude Code version, yet their dialogs behave differently. On Ingrid's laptop, pressing `y` accepts a confirmation dialog. On Kofi's fresh install, the same letter does nothing there unless the dialog itself shows it as a key.

The difference sits in Ingrid's `~/.claude/keybindings.json`. Before v2.1.280, Claude Code bound `y` to `confirm:yes` and `n` to `confirm:no` by default, in addition to Enter and Escape. She generated her file with `/keybindings` during that period, so it lists both bindings in the `Confirmation` context, and updating didn't remove them. They stay in effect until she deletes these two lines:

```json
"y": "confirm:yes",
"n": "confirm:no"
```

Once she removes them, Claude Code applies the change automatically, with no restart.